**How to set up and run `/commercial-legal:review`**

These steps prepare the contract review skill in the commercial-legal plugin of Anthropic's claude-for-legal repository.

**1. Fill in the playbook.** The skill starts by loading `~/.claude/plugins/config/claude-for-legal/commercial-legal/CLAUDE.md`. If placeholders remain there, Claude is told to stop and say: "Run `/commercial-legal:cold-start-interview` first — I need to learn your playbook before I can review against it."

**2. Choose whether routing is confirmed.** Routing is the choice of which review skill handles each document. The `confirm_routing` field under `## Review preferences` in the same file controls whether the user approves that choice:

```markdown
## Review preferences

confirm_routing: true   # Set to false to skip routing confirmation and proceed automatically
```

The default is `true`, and a missing field is treated the same way. The cold-start interview should ask about this preference, and the user can switch it to `false` as trust builds.

**3. Supply the agreement.** A file path, a Drive link, a contract lifecycle management (CLM) ID and pasted text are all accepted, and Claude asks if nothing is given.

```
/commercial-legal:review https://drive.google.com/file/d/ABC123
```

```
/commercial-legal:review
[paste agreement text]
```

The skill is also meant for plain requests such as "check this MSA" or "is this NDA okay", and for attached inbound agreements.

**4. Respond to the routing check.** With confirmation on, Claude is instructed to state the agreement type, list how each identified document will be handled, and hold until the user answers. A correction is applied and the review goes ahead. With confirmation off, no question is asked, and the routing decision is logged at the top of the review memo so the user can see what was applied.